An Outcome in Claude Managed Agents specifies what "done" looks like for a task. It combines a `description`, a rubric, a grader and an iteration bound set by `max_iterations`, and it is delivered as a `user.define_outcome` event. The launch-your-agent skill derives the Outcome from its interview questions on "done" and on evidence, then saves it across three build-kit files: `outcome.md`, `first_prompt.txt` and `kickoff.json`.